**Tool reference: Filesystem extension in the Claude plugin marketplace**

Fourteen tools come with Filesystem, the marketplace extension that gives Claude direct read and write access to the files on a user's local filesystem. The extension runs on version v2026.7.4 of the package `@modelcontextprotocol/server-filesystem`. The marketplace listing presents the tools as a single list of names, and the grouping below sorts them by the words in those names.

**Names that begin with "read" (four tools)**
- `read_file`
- `read_text_file`
- `read_media_file`
- `read_multiple_files`

**Names about writing, editing, creating or moving (four tools)**
- `write_file`
- `edit_file`
- `create_directory`
- `move_file`

**Names about listing directories or showing a tree (four tools)**
- `list_directory`
- `list_directory_with_sizes`
- `directory_tree`
- `list_allowed_directories`

**Names about searching or file information (two tools)**
- `search_files`
- `get_file_info`

Three groups of four and one group of two account for all 14. Several names come in close variants that are easy to confuse. Reading has a plain `read_file` alongside text, media and multiple-file forms. Directory listing appears as both `list_directory` and `list_directory_with_sizes`, and `list_allowed_directories` is a separate tool with a plural ending. Every name is written in lowercase with underscores between the words, and none of the 14 names contains the word "delete".